**Firewall allowlist for AWS sign-in inside Claude Desktop on 3P**

A firewall team preparing for users who sign in to IAM Identity Center from Claude Desktop on 3P needs to permit `oidc.<sso-region>.amazonaws.com` and `portal.sso.<sso-region>.amazonaws.com`, because both the sign-in flow and token refresh call them. An allowlist built from the **Egress** section of the in-app configuration window, with the SSO keys set, already contains them. The browser also visits `*.awsapps.com` (the AWS access portal) and any federated external identity provider. The `<sso-region>` value comes from `inferenceBedrockSsoRegion`, one of the keys for in-app AWS sign-in to Amazon Bedrock.